Sending a message from Python to Claude Opus 5.6 on the global endpoint of Claude Models on Google Cloud (Google managed) takes a project ID, the region `"global"`, and Application Default Credentials for authentication. Without data sharing on or zero data retention approved for this model, the project gets a 403 error. The Anthropic SDK class for the job is `AnthropicVertex`.

```python
from anthropic import AnthropicVertex

project_id = "MY_PROJECT_ID"
region = "global"

client = AnthropicVertex(project_id=project_id, region=region)

message = client.messages.create(
    model="claude-opus-5-6",
    max_tokens=1024,
    messages=[
        {
            "role": "user",
            "content": "Hey Claude!",
        }
    ],
)
print(message)
```